**Q: I'm wiring up a call to pull token usage broken out by dimension for my org. Which request headers does that endpoint take?**

The Claude API's Get Token Usage By Dimension endpoint, `GET /v1/organizations/analytics/usage`, has two listed request headers. `anthropic-beta` is an array of beta values, and `anthropic-version` is a string. Only `anthropic-version` is marked optional.

The endpoint is in beta. The call needs an API key with the `read:analytics` scope, or an Admin API key. Organizations with HIPAA readiness enabled can't use it, and their requests return a 400 error. The report itself, including the date range, filters and grouping, is shaped through query parameters such as `starting_at` and `group_by[]`.